**`limit` query parameter on List Spend Limit Increase Requests**

`limit` is an optional numeric query parameter of the Claude API endpoint `GET /v1/organizations/spend_limit_increase_requests`. Its default is 20, which applies when the parameter is not sent. The minimum accepted value is 1 and the maximum is 1000. The call below sets it to 100 in place of the default.

```bash
curl "https://api.anthropic.com/v1/organizations/spend_limit_increase_requests?limit=100" \
    -H 'anthropic-version: 2026-10-21' \
    -H "Authorization: Bearer $ANTHROPIC_API_KEY"
```